Large tool outputs can pile up in a Claude agent's context as a task runs through its turns. For example, an agent might read several big files early and keep carrying their contents afterward. A cost reviewer reading the application's code looks for that accumulation and notes the loop's depth in turns. Together these two observations form the loop check in a Claude API cost profile.